Two steps stand between a custom tool returning an address and the agent being able to open it when tools are called from scripts on Claude Managed Agents (beta). Claude reads that the script finished, and then Claude writes the complete URL in a message or a subsequent script. Results flagged `is_error: true` never make a URL count. Note that a tool echoing a script-built string can still make that URL fetchable. This sequence governs `web_fetch` in any session that uses async tools.